**`BetaBase64PDFBlockParam` in the Anthropic Python SDK**

`anthropic.types.beta.BetaBase64PDFBlockParam` was a deprecated type alias in the `0.x` releases of the Anthropic Python SDK. Version 1 of the SDK removed it, so code that refers to the old name has to change when upgrading. The type to use in its place is `BetaRequestDocumentBlockParam`, found in the same `anthropic.types.beta` module.

```python
# 0.x
from anthropic.types.beta import BetaBase64PDFBlockParam

# v1
from anthropic.types.beta import BetaRequestDocumentBlockParam
```